Whether a fallback model thinks before continuing a refused Claude response depends on the last piece of the partial output. A server or MCP tool result in that position keeps thinking on, and anything else leads to the text being resumed directly. This applies to fallback credit (beta) refusals whose token can continue the response. Their `content` is purely model output, with the refusal's explanation kept apart in `stop_details.explanation`.